**Does `CLAUDE_CODE_SUBPROCESS_ENV_SCRUB` affect hooks in Claude Code? Anything else that strips a hook's environment?**

Yes. A hook process inherits the parent environment, and when you set `CLAUDE_CODE_SUBPROCESS_ENV_SCRUB` to `1`, Claude Code takes out the variables that the environment scrub covers. This applies to most hooks, so don't assume it reaches every one.

A second case depends on the session's configuration. In a session that gets the HIPAA configuration, Claude Code also removes Anthropic credentials from the hook's environment. Apart from these two cases, the variables Claude Code removes from a hook's inherited environment include the `OTEL_*` exporter variables and `CLAUDE_CODE_OAUTH_TOKEN`.